The number 45 million is the benchmark that Anthropic uses when it reports on the average monthly active recipients of its online services in the EU, an average taken over six months. Anthropic's duty to publish that information comes from Article 24(2) of the DSA, while the threshold itself sits in a different provision. The 45 million figure is set out in Article 33(1) of the DSA.